**Keeping one important background session alive**

Grace, a release manager, has many Claude Code sessions running in the background. One of them tracks her release checklist and sits idle for long stretches. To keep it around, she had been sending it a throwaway message now and then.

Pinning is the better tool. In `claude agents`, pressing `Ctrl+T` pins a background session. Claude Code 2.1.147 (May 21, 2026) changed three things about pinned sessions: they stayed alive when idle, they were restarted in place to apply Claude Code updates, and under memory pressure they were shed only after non-pinned sessions.

Grace opens `claude agents` and pins the checklist session with `Ctrl+T`. Pinning is not a guarantee, since a pinned session can still be shed under memory pressure once the non-pinned ones have gone.